**What syntax do path patterns use on a Claude Tag Bundle Domain? I tried `/docs` expecting a prefix match.**

They are RE2 regular expressions, and a pattern can match anywhere in the path. A bare `/docs` is therefore not tied to the start of the path. When you call the Claude API's beta Update Bundle Domain endpoint to change a Bundle's network rule, anchor the expression yourself:

```json
{
  "match": {
    "path_patterns": ["^/docs(/|$)"]
  }
}
```

Here `^` fixes the match to the beginning, and `(/|$)` requires either a slash or the end of the path after `docs`. You send `match.path_patterns` as the whole list of patterns. Setting it to null makes the rule cover every path.